Before circulating any reading to the leadership group, Devon, chief of staff to a CTO, checks where the advice comes from. A colleague has forwarded him a document about introducing AI coding tools to a whole engineering department, and he wants to know what its recommendations rest on.

The document is Anthropic's guide "Scaling Agentic Coding Across Your Organization," and it names two foundations. One is insights from Anthropic's Applied AI team. The other is lessons learned from Anthropic's customers. From those two inputs, the guide draws best practices for rolling out agentic coding tools like Claude Code across an organization.

Devon can therefore describe it accurately in his cover note: the guide is Anthropic's own, it is aimed at technical leaders, and Anthropic says it is based on what the Applied AI team contributed and what was learned from customers.